A developer at a film post-production house has two jobs on the list: get Claude going in a new color-grading channel on Slack, and manage the defaults for the whole workspace. Is that one kind of Terraform block or two?

It is two, in Anthropic's Terraform provider for Claude Tag (Claude in Slack, whose beta API only Claude Enterprise organizations can use). The resource `anthropic_beta_claude_tag_slack_channel` can set a channel up in Claude Tag and then manage its settings, so it suits the color-grading channel. The resource `anthropic_beta_claude_tag_slack_workspace` manages the settings of a workspace that is already set up, for example one that an organization owner connected.

One hazard applies to both. When the channel or workspace is already set up, the first apply clears stored settings that `settings` leaves out, and they can't be restored. The developer should import it or write out each setting to keep.